**Q: TypeScript Agent SDK, file checkpointing is on. I've been overwriting my checkpoint variable with the UUID of every user message and rewinding to the last one. Is that right?**

A: Not safely. A user message that carries a tool result isn't a checkpoint, and rewinding to its UUID causes a "No file checkpoint found for this message" error. To restore files to their state before your prompt in the TypeScript Claude Agent SDK, iterate the `query()` response with `for await` and store only the first user message's UUID:

```typescript
import { query } from "@anthropic-ai/claude-agent-sdk";

const response = query({
  prompt: "Add doc comments to utils.ts",
  options: {
    enableFileCheckpointing: true,
    permissionMode: "acceptEdits" as const,
    extraArgs: { "replay-user-messages": null }
  }
});

let checkpointId: string | undefined;

for await (const message of response) {
  if (message.type === "user" && message.uuid && !checkpointId) {
    checkpointId = message.uuid;
  }
}
```

The `!checkpointId` check keeps the first value, which you later pass to `rewindFiles()`. The `replay-user-messages` argument is required for the UUIDs to appear.